**Two repos, two TypeScript SDK versions, plus a Python worker. One way to enable eager tool streaming?**

It depends on the language and version. `eager_input_streaming` makes the Claude API stream a tool's input fragments unbuffered on streamed requests. With the tool runner (beta), Python passes it through the decorator:

```python
@beta_tool(eager_input_streaming=True)
```

In TypeScript, `betaZodTool()` and `betaTool()` accept it as an option in `@anthropic-ai/sdk` 0.136.0 and later. The repo on an older version spreads the tool and adds the field:

```typescript
const tool = { ...betaZodTool({...}), eager_input_streaming: true }
```

The API no longer validates that tool's input once the flag is set. `betaZodTool` and typed `@beta_tool` functions check it for you, while `betaTool()` needs validation inside `run`.